**Q: I keep telling the AI to "make it look good" and the results don't help at all. What am I doing wrong?**

Claude Academy's course "AI Fluency for Builders" addresses that exact phrase: "make it look good" is a wish, not a spec, and it produces nothing useful. The course's advice is to describe the experience you want with the same precision you would use to describe a function.

For an interface, that means stating the user flows, the information hierarchy and the interaction patterns. On a clinic wait time screen, for example, you could say which piece of information users should see first, how the page acknowledges an action, and what it tells people to do when something goes wrong.